**I just added Privacy Legal to Claude and I'm not sure where to begin. How does it get to know the way my team handles privacy?**

Begin with `cold-start-interview`, the component of the Privacy Legal plugin meant for the first run. The interview learns your privacy practice and writes a file named CLAUDE.md. It draws on three of your documents: your policy, your Data Processing Agreement (DPA) template, and a reference Privacy Impact Assessment (PIA). The Claude marketplace listing also names later occasions for using it, namely when CLAUDE.md is missing or when the file has placeholders in it. To change a single item afterwards, the plugin has a separate component, `customize`.